`anthropic.BetaToolRunnerParams` is the second argument when the beta tool runner in the Claude API's Go SDK is created, and it looks the same for tools that came from an MCP (Model Context Protocol) server as for any others. It wraps the request in `BetaMessageNewParams` and accepts `MaxIterations`. The first argument is the `[]anthropic.BetaTool` slice of converted MCP tools, named `tools` below, while `params` holds the request.

```go
runner := client.Beta.Messages.NewToolRunner(tools, anthropic.BetaToolRunnerParams{BetaMessageNewParams: params, MaxIterations: 5})
```